Analysts on a data team ask a notebook assistant, built on the Claude API, to write snippets that send survey comments to a language model for tagging. To keep the snippets consistent, the maintainer wrote a find-and-replace step that overwrites whatever model name shows up in the generated code.

A prompt can handle this directly. When an LLM-powered app needs a model string (the model ID, the exact text that identifies a model in a request), give Claude both the model's name and that ID:

```text
When an LLM is needed, please default to Claude Opus 5.6 unless the user requests
otherwise. The exact model string for Claude Opus 5.6 is claude-opus-5-6.
```

The first sentence sets the default and still lets an analyst ask for something else. The second supplies the precise value, `claude-opus-5-6`. For a different default, substitute that model's name and its model ID.